`No shell command in <name> was run` is a Claude Code error about a skill or command file, where `<name>` identifies that skill or command. Such files can contain dynamic context commands, shell commands written as `` !`<command>` ``. The error means one of them holds a character that the Bash tool or the PowerShell tool refuses. Both tools reject any raw control character except a tab or a newline. The PowerShell tool has two additional refused characters, U+FEFF and U+180E.